**Q: I chair our production meeting. How does the Claude for Manufacturing report tell me what needs doing, and who it lands on?**

The "Today's actions" section of the `daily-production-report` page has one row per exception that needs someone. Each row gives the issue, its impact (on a commitment where traceable), the next step, the owner role and a type. A decision is waiting on an approval, such as a reschedule move for the scheduler. An investigation is something to find out first, such as an uncoded stop. An observation needs no action today. The owner is the role the data names, otherwise "suggested: <role>", and never a person's name the data does not hold. With nothing waiting, the report says "No decisions waiting today."